Aisha joined a mobile team last week. A teammate added the company's shared plugin source to her Claude Code setup, but she has no list of what it offers. She also installed one add-on on her first day and can't remember what came with it or how to get rid of it.

Claude Code has a place for each question. A plugin is an installable bundle of components such as skills, subagents and hooks, and a marketplace is a shared source that plugins resolve through. The Discover tab lists the plugins on Aisha's marketplaces, so she can search them and pick one. For what is already installed, she uses the plugin panel. It shows everything that the plugin added, and it is where she manages the plugin or uninstalls it.